Function-calling reliability, output consistency under tool orchestration and latency came first, and cost counted only after all three were met. Those were the priorities when the voice agent platform Vapi picked a model for Composer, its AI agent for building voice agents through conversation. To compare candidates, live production traffic was divided with feature flags among Claude Opus, Claude Sonnet, Claude Haiku and other providers' models, and Vapi tracked tool success rate, error classes and user-level outcomes.